**Getting a summary as the tool runner's final result (Anthropic TypeScript SDK)**

If the final value from `anthropic.beta.messages.toolRunner()` turns out to be a conversation summary, a compaction was scheduled on what proved to be the last turn. In that case the runner still carries out the compaction and ends afterward. Since the compaction response arrives last, both `await runner` and `runner.done()` resolve to it, as long as the API returned a summary. The scheduling call is `runner.compactBeforeNextTurn()`, used with the `compact-2026-09-04` beta in `betas`.